**Your runner already has working git credentials: is anything else needed?**

Deepak operates Claude Code self-hosted runners, the processes that run cloud sessions on his company's own machines (public beta, Team and Enterprise plans). His wrapper script already exchanges each session's JWT for a short-lived token from the company's token service, and the code lives on a git host other than github.com. A colleague suggests letting Anthropic handle git instead.

The colleague means the Anthropic git proxy, enabled with `--use-anthropic-git-proxy`, in which Anthropic serves git for the runner's sessions. Deepak can leave it off. A runner that reaches the git host with its own credentials doesn't need the proxy, and such a runner's git works with any git host. Switching it on would break his setup, because Anthropic serves a session only when every repository in it is on github.com.